**Undertriggering fixes that backfire on Claude Opus 4.5 and 4.6**

Undertriggering fixes are forceful prompt lines written to make a model use tools or skills that it was neglecting. Claude Opus 4.5 and Claude Opus 4.6 are more responsive to the system prompt than previous models, so such lines might now cause the opposite problem, overtriggering. Softening the language is the fix. Replace this:

```text
CRITICAL: You MUST use this tool when...
```

with more normal prompting:

```text
Use this tool when...
```